**I'm new to this and assumed that once my Zoom account has Video SDK, everything in the UI Toolkit just works. Is that right?**

Not necessarily. The Video SDK licensing reference in the Zoom Plugin for Claude, a partner-built plugin in Anthropic's knowledge-work-plugins repository, says some UI Toolkit features require paid add-ons. Its examples are recording, phone and captions, and it ends that list with "etc.", so those three are not the complete set. An account being enabled for Zoom Video SDK is treated as a separate question from whether an add-on is needed. If captions fail in your UI Toolkit app, for instance, a missing paid add-on is one thing to check.